Every night, a sales intelligence product refreshes short profiles of several thousand companies with current news. The developer loops over the list and sends one Claude Messages API request per company, assuming that live web lookups cannot be submitted as a bulk job or would cost extra there.

The Message Batches API fits this job, and its requests can include the web search tool, which lets Claude fetch current web content and cite its sources. Web search calls made through the Message Batches API are priced the same as those in regular Messages API requests. On the Claude API, that price is $10 USD per 1,000 searches, plus standard token costs for search-generated content.

The developer can submit the company profiles as a batch with the web search tool included. Scheduling needs some slack, because the Batches API throttles web search requests for each organization.